A graduate student writing about AI agents wants to know whether Anthropic invented a safety approach from scratch for its agent that acts across people's accounts, or built on earlier work.

Anthropic's answer is that Claude Duet is new but the thinking behind it is not. Claude Duet rests on two layers of protection. One is safety training in the Claude model itself. The other is the set of safeguards that exist in products like Claude Code and Claude Managed Agents. On top of both, Anthropic added new protections for working across a user's accounts and acting on the user's behalf.

For the origins, the student can cite Anthropic's 2025 framework for safe and trustworthy agents. That framework puts people in control and treats privacy and secure interactions as basic requirements.